# Pairing session: a first Docker Compose token switch on a Claude Enterprise MCP tunnel

**Ines:** I have the new connect token for our Claude Enterprise MCP tunnel. Where do I run things?

**Marek:** In the install's deployment directory, unless a step says otherwise, and in a single shell from start to finish. Also check that the tunnel is under its tunnel client limit, since two clients will briefly run.

**Ines:** It is. Can I write the token now?

**Marek:** Once our secrets manager has the old one, because this replaces the stored copy. The old token stays in the manager until it's revoked.

```bash
(
  sudo -v && printf 'Connect token: ' && read -rs TOKEN; echo
  [ -n "$TOKEN" ] && printf %s "$TOKEN" |
    sudo install -m 0400 -o 65532 -g 65532 /dev/stdin data/connect-token &&
    sudo ls -l data/connect-token
)
```

**Ines:** The listing has the current time and a size above zero.

**Marek:** That's what we want. Now start a second tunnel client, which reads the new token.

```bash
OLD=$(docker compose ps -aq tunnel-client)
docker compose up -d --no-deps --no-recreate --scale tunnel-client=2 tunnel-client
NEW=$(docker compose ps -aq tunnel-client | grep -v "$OLD")
```

**Ines:** And the original client?

**Marek:** This removes it, but only if the new one has authenticated.

```bash
sleep 5; docker logs "${NEW:?}" 2>&1 | grep "at capacity" ||
  { docker logs "$NEW" 2>&1 | grep "relay authenticated" && docker stop "$OLD" && docker rm "$OLD"; }
```

**Ines:** It printed nothing.

**Marek:** Run it once more. Silence a second time, or `at capacity`, means we remove the second client.

**Ines:** Now it says `relay authenticated`.

**Marek:** Then we continue.